Running Claude as an autonomous agent calls for a harness around the model: a secure sandbox, tools the agent can use, and a way to stream what happens. Claude Platform offers these in fully managed form, with built-in tools and streaming over server-sent events. Agents, containers and sessions are all set up or run with API calls. The product is Claude Managed Agents, whose beta began on April 8, 2026 with the header `managed-agents-2026-04-01` required on all of its endpoints.